The Claude Admin API's Reveal Tunnel Token endpoint, `POST /v1/organizations/tunnels/{tunnel_id}/reveal_token`, fetches an MCP tunnel's connection token live every time it is called. Anthropic does not store the token value. The endpoint is deprecated, superseded by `/v1/tunnels` on the Claude API, and will be removed after a migration window.